**Q: I'm running experiments most days, so I can't drop everything. How long would the complete problem selection workflow in Anthropic's Bio-Research plugin take me?**

For someone in your position, the scientific-problem-selection meta-framework (Skill 9, which leads you through Skills 1-8) estimates 4-6 weeks, its figure for spreading the work out alongside other commitments. Done intensively, as focused full-time work, its estimate is 1 week. If you expect to iterate, it says to add 50% more time.

Skill 9 makes its own case for the cost with this line: "You'll invest time once to save years of potential missteps."